Noor lowered `max_tokens` again and again until her tabletop-campaign generator stopped raising `ValueError`, and now the limit is smaller than the adventures she wants. She would like her large limit back.

The error comes from a guard in the Claude API's Python SDK: it refuses non-streaming requests that it estimates will exceed roughly 10 minutes, because idle connections drop. The fix is to stream. She can use the recommended `messages.stream()` helper:

```python
with client.messages.stream(
    model="claude-opus-5-6",
    max_tokens=64000,
    messages=[{"role": "user", "content": "Write a full campaign"}]
) as stream:
    final_message = stream.get_final_message()
```

Adding `stream=True` to `client.messages.create()` works as well, though it yields raw events and accumulates no final message. If she has a reason to keep the call non-streaming, the remaining option is to override `timeout` explicitly, which also suppresses the guard.